Five developers on a fitness-coaching app pass a wearable vendor's API key around in chat so that each can run test sessions. Their lead wants one shared copy that everybody can use.

A vault in Claude Managed Agents does this. Vaults are credential stores scoped to the API workspace, and anyone there with a developer or higher role can create, read and attach them. One person saves the key, and the others list that vault in `vault_ids` when they create a session.

Reading is limited to metadata, because secrets are write-only. Teammates can see that a credential exists, but nobody gets the key's value back, including the person who stored it. The lead should also expect the sharing to be workspace-wide: any member with a developer or higher role can attach the vault, so their sessions can use the key.